**Why didn't max effort carry over to my next Claude Code session?**

*Yesterday I picked max with `/effort`, and today it's gone. Other levels stick. Is this a bug?*

It is intentional. Effort tells the model how many resources to spend, and max uses enough of them that Claude Code makes it session-only so you cannot leave it on by accident. Levels from low through xhigh persist into the next session once you set them with `/effort`, but max does not. The exception is the `CLAUDE_CODE_EFFORT_LEVEL` environment variable. Setting max there is the way to keep it beyond one session:

```bash
export CLAUDE_CODE_EFFORT_LEVEL=max
```